After someone archives a subagent used by the agent behind a cron-scheduled deployment in Claude Managed Agents (beta), the deployment fails at its next trigger and pauses. Removing or replacing the subagent on the agent is not enough, since the deployment stays on its old agent version. It must also be updated with the same agent ID in `agent` to pick up the latest version, and then unpaused. The failed run record identifies this situation with `agent_archived_error`.